A music teacher tells the developer of her studio's Android app, Ravi, that the meeting screen appears as usual but she never gets into the lesson. Nothing has crashed, which leaves Ravi unsure where to look.

The Meeting SDK Android runbook in the partner-built Zoom plugin for Claude includes a fast decision tree with this exact symptom. When the UI loads but cannot join, it points to a wrong role, ZAK or password field, or to invalid meeting data. A ZAK is the credential that the runbook lists for host start flows when needed.

Ravi therefore examines what the app sends with the join or start attempt. He checks that the teacher's role is correct, that the ZAK and password fields hold the right values, and that the meeting data, such as `meetingNumber`, is valid.